A group sponsors a Model Context Protocol (MCP) Specification Enhancement Proposal (SEP), but one individual, a Maintainer or Core Maintainer, acts for that group. A qualified working group lead (WG Lead) may do so when a working group is the sponsor, and the designated Core Maintainer does so when the Core Maintainers are. The SEP records this person as `Name (@handle), on behalf of the Transports Working Group` or `Name (@handle), on behalf of the Core Maintainers`, and the place for that value is the `Sponsor` header.